A database insert crashes in a weather-analytics company's results tracker, which stores every Claude Enterprise plugin pre-import check. The schema insisted on a branch name, and this run came back without one.

In a Plugins API marketplace validation report, `ref` is the name of the branch that was read, and it is `null` in three cases: no branch was named and the default branch was read, the request gave a commit SHA, or the content was an archive sent to `validate_archive`. The column has to allow empty values.

`commit_sha` identifies the commit that was validated, which makes it the better field for tracing a `validate_repository` run. For archives it deserves caution. When the `.zip` was downloaded from a Git host, the value is the commit that the host recorded in the ZIP file's comment field, if there is one, and it is not verified.